# Decision guide: which compliance activity answers the question

The Compliance API's `GET /v1/compliance/activities` accepts an `activity_types[]` filter, which cannot be combined with `exclude_activity_types[]`. These questions each lead to one type. RBAC means role-based access control.

**"Was this group looked at?"** Choose `group_viewed`, and compare its `group_id`, the tagged ID of the viewed group, with the group in question.

**"Which skills and plugins are no longer shared with this group?"** The type is `group_skill_shares_revoked`, written when an RBAC group's skill shares in one organization are revoked in bulk. Tagged IDs appear in the optional `skill_ids` and `plugin_ids` arrays. For a total, read `revoked_count`, which equals the two array sizes added together.

**"Which audience holds each visibility facet of an RBAC group after an edit?"** Pick `group_visibility_updated` and read its `policies` entries. Each pairs a `visibility_type` (`"discover"`, `"share_with"`, `"view_members"` or `"unspecified"`) with an `audience` (`"everyone"`, `"members"`, `"none"` or `"unspecified"`).

**"Did Inference hooks block a particular request?"** Inference hooks inspection asks the organization's endpoint for an allow or deny answer. A denied and blocked request appears as `inference_hooks_request_denied`. Its optional `surface` gives the product surface, such as `"claude-ai"` or `"claude-code"`, and its `conversation_id`, when available, takes a format determined by that surface.

**"Was Inference hooks inspection suspended altogether?"** That is a matter for `inference_hooks_circuit_breaker_tripped`. It concerns the organization's inspection as a whole: failing calls to the endpoint crossed a threshold, and the circuit breaker tripped automatically to protect live traffic.